A consulting firm's automation makes a fresh set of Slack tools for Claude on every client project and never cleans up. One Monday, creating the next set fails with `bundle_limit_exceeded`. Owen, the platform administrator, looks for a call that would clear out old ones.

These sets are Claude Tag bundles, created through the Claude Tag API, which is in beta for Claude Enterprise organizations. The error means the organization has 400 or more bundles. The fix is to delete one, and bundles are deleted in claude.ai.

Owen can still use the API to choose what to remove. Under `https://api.anthropic.com/v1/organizations/claude_tag`, `GET /bundles` lists bundles, 20 at a time by default, and `GET /bundles/{bundle_id}/targets` shows the channels and workspaces that a bundle is attached to. `DELETE /bundles/{bundle_id}/targets/{id}` only detaches a bundle, so the deletion itself happens in claude.ai.